Comment commands such as `@claude review` in Code Review, Claude's managed GitHub review service, take effect only under certain conditions. The pull request must be open. The command must go in a new top-level comment; an inline comment on a diff line, the body of a review, or an edit to an earlier comment doesn't count. The commenter needs write, maintain, or admin permission on the repository, which Claude checks with GitHub for each person. Comments from bots don't start reviews.